**My status check spins without pausing**

*Still learning, so be gentle! I put the batch retrieve call in a `while True` and it fires nonstop. What should a sensible Python polling loop for Claude's Message Batches API look like?*

Add an exit condition and a sleep. Each pass retrieves the batch by its `id`, leaves the loop if `processing_status` equals `"ended"`, and otherwise waits before asking again:

```python
import time
import anthropic

client = anthropic.Anthropic()

MESSAGE_BATCH_ID = "msgbatch_01HkcTjaV5uDC8jWR4ZsDV8d"

while True:
    message_batch = client.messages.batches.retrieve(MESSAGE_BATCH_ID)
    if message_batch.processing_status == "ended":
        break
    print(f"Batch {MESSAGE_BATCH_ID} is still processing...")
    time.sleep(60)

print(message_batch)
```

`time.sleep(60)` spaces the checks one minute apart. When the loop exits, all requests in the Message Batch have finished processing and the results are ready.